**Q: My understanding is that the cutoff is key setup: any Security posture comment written after we configure CMEK is under our key. Correct?**

The cutoff is the moment your key takes effect, which can come later than setup. A customer-managed encryption key (CMEK) might not take effect as soon as you set it up.

On the Security posture page in claude.ai, a comment is the written answer saved with an attestation. One saved in the gap between setup and the key taking effect stays under Anthropic's key, just like a comment saved before you had CMEK. Comments saved after the key takes effect are stored encrypted with your key. The attestation's fields are not encrypted with your key at any point.